**Fetching plugins from a private repository**

Wen, a platform engineer, added the team's private Git repository as a plugin marketplace and gave it no sign-in details. Every developer already has Git access, and Wen wants the app to use it.

In Claude Desktop on 3P (third-party deployment), the `credentialKind` field of an `allowedPluginMarketplaces` entry chooses what is sent with a fetch. Left unset, nothing is sent. The values are:

- `anonymous` for no credential.
- `userGit` for the user's Git credential.
- `credentialHelper` for a helper script's output.
- `inferenceCredential` for the gateway or bootstrap credential.

```json
{
  "source": "git",
  "url": "https://git.example.com/platform/plugins.git",
  "credentialKind": "userGit"
}
```

`inferenceCredential` is allowed only when `source` is `url`, and the manifest must then be on the gateway's or bootstrap server's origin.